**Claude Opus 5.6, Sonnet 5.6, Fable 5.2 and Mythos 5.2: 400 after a `tools[]` edit**

Claude Opus 5.6, Claude Sonnet 5.6, Claude Fable 5.2 and Claude Mythos 5.2 reject earlier thinking blocks once a tool's entry in `tools[]` has been edited during the conversation. The request that sends those blocks back gets a 400, and this holds for every account. The four models are not necessarily the full set: other models that run the same check may return the error too.